To run Claude Managed Agents sessions on their own infrastructure, the four poller demos in Anthropic's claude-quickstarts repository have a process on the host ask for work, authenticating with the environment key, and give every claimed session a short-lived sandbox of its own. What the host polls is an environment that acts as a queue of work and does not describe a sandbox template. That is the self-hosted environment, set by `config: {type: self_hosted}` in the file `environments/self-hosted.yaml`.